**Q: Order of the parts in the contract-review SaaS example output?**

The worked SaaS example for the contract-review skill in Anthropic's Small Business plugin (`flagged-summary-saas.md`) has seven parts. It opens with a short contract summary. Red flags follow, headed "push back before signing," and then yellow flags, headed "negotiate if possible." Next come the green "Key terms to note," then a negotiation playbook laid out as a table. After the table sits a disclaimer that the review is not legal advice. The last part is a note saying that a redlined DOCX, a Word document with the suggested edits as tracked changes, was exported.